An engineering manager fields complaints from his team that they keep "running out" in Claude Code, and he is about to treat every report as a spent allowance. Reading the exact wording first matters. Most usage-limit errors in Claude Code do mean that a quota tied to the account or plan has been reached, but three messages work differently.

`Server is temporarily limiting requests` is a server-side throttle that has nothing to do with the plan quota. `Usage credits required for 1M context` is an entitlement check, meaning a check of what the plan includes, and not an exhausted quota. `The prompt to confirm went unanswered` means a consent prompt for usage credits closed without an answer, whether or not any quota was reached.

He can ask each developer to paste the message and sort the reports by these three exceptions.